**`PreToolUse` hook for a migrations folder**

A `PreToolUse` hook runs before a tool call in Claude Code, and one that exits with code 2 for paths under `migrations/` enforces the rule "don't touch the migrations folder". You can have Claude create it, then check the result in `/hooks`:

```text
write a hook that blocks edits to the migrations folder
```

To block edits made by some shell commands as well, pair the hook with an `Edit(./migrations/**)` deny rule in your permission rules.